A property-management helpdesk on Claude Fable 5.2 has a bug that rewrites earlier messages, and tenants' chats die with 400 errors. The repair will take a week, so the team wants chats to keep running meanwhile.

The errors come from the prefix check, which rejects `thinking` blocks whose preceding `system` prompt, `tools`, or messages changed. The setting `prefix_mismatch_behavior` decides the outcome. Its default, `"error"`, is right for production when a mismatch could only indicate a bug in the code. Setting it to `"drop_block"`, together with the `thinking-binding-controls-2026-08-01` beta header, discards the affected blocks and lets the request proceed without that reasoning.

The helpdesk can use `"drop_block"` while the faulty edit is being fixed. It is a temporary measure, since dropped blocks can raise output tokens, so the team should return to `"error"` afterward.